**Read access that exposes a tunnel's CA key**

Two kinds of access reveal the certificate authority (CA) key stored in a Claude Enterprise MCP tunnel deployment: reading the namespace's Secrets on Kubernetes, and reading the `data/` directory on Docker Compose. If a company CA were supplied to the stack, its key would be open to everyone with that access. For this reason, the CA that you bring under "Your own CA" is a dedicated one made for that tunnel, and the company CA stays out.